Users of Grace's documentation tool complain that the approval dialog says only "Claude wants to use Edit", which gives them nothing to judge. She wants it to show which file is changing and how.

The details are already available in the Claude Agent SDK. The second argument of the `canUseTool` callback, `input`, contains the parameters Claude is passing to the tool, and the application can display them so the user can allow or reject the action. The fields depend on the tool:

- `Bash` has `command`, `description` and `timeout`.
- `Write` has `file_path` and `content`.
- `Edit` has `file_path`, `old_string` and `new_string`.
- `Read` has `file_path`, `offset` and `limit`.

For an `Edit` request, Grace can show `file_path` with `old_string` beside `new_string`. In TypeScript, these lines inside the callback display a shell command:

```typescript
if (toolName === "Bash") {
  console.log(`Command: ${input.command}`);
  if (input.description) console.log(`Description: ${input.description}`);
}
```